**Q: I'm working through "AI Fluency for pK–12 Educators" on Claude Academy and I'm almost done with the responsible-use lessons. What's left after those?**

Two parts remain, each with one lesson. After "Using AI responsibly", the course moves to a part called "Putting it all together", whose lesson is "Tying it all together". The final part is "Conclusion and badge", and its lesson is "Closure and enrichment". The part and lesson names are easy to mix up: "Putting it all together" is the heading of the part, while "Tying it all together" is the lesson within it. Following "Closure and enrichment", the outline of "AI Fluency for pK–12 Educators" lists a Course Quiz and a completion badge.